An incoming message can be the one that brings a conversation with Claude up to its limit, so the Claude Cookbook's instant compaction example in Python tests for that first and appends the message afterward. If the tokens already in context plus an estimate for the new text reach the limit, the prebuilt summary (the session memory) is swapped in instantly, with no summary generated on the spot. The swap is done by `compact()`, which `InstantCompactingChatSession.chat()` calls at the top of each turn when needed:

```python
def chat(self, user_message: str) -> tuple[str, anthropic.types.Usage, str | None]:
    if self.current_context_window_tokens + estimate_tokens(user_message) >= self.context_limit:
        self.compact()
```